**I assume the Print.com connector in Claude only handles the basic product, and I'd have to go elsewhere for finishing and extras. Correct?**

That assumption is mistaken. The Print.com connector for Claude lets you configure a print product down to its finishing options within the conversation. Accessories are covered too: Print.com lists a feature called "Accessories & finishing," which lets you discover relevant add-ons and add them to any product. Among the connector's tools is one named `get_product_accessories`. Both the detailed configuration and the extras are therefore handled without leaving Claude.